**Q: I always thought using AI just meant automation. Does Anthropic's AI Fluency course treat it as more than that?**

Yes, automation is only one of the categories. The Claude Academy course "AI Fluency: Framework and foundations" identifies three ways of engaging with AI: Automation, Augmentation, and Agency. Being able to distinguish the three is one of the outcomes that the course sets for learners. They are a separate list from the course's 4D framework, whose four competencies are Delegation, Description, Discernment, and Diligence, and which you learn to apply to your AI interactions.